A freight-quoting service checks on its agent with a hand-written Python loop over raw HTTP. One morning the worker has been stuck on a single request for hours, although the developer had set `timeout=(5, 60)` in `requests`. Switching to `httpx.Timeout(120)` would not have saved him.

When polling Claude Managed Agents events this way, those settings are per-chunk read timeouts. The clock resets every time a byte arrives, and neither `requests` nor `httpx` has a built-in total wall-clock timeout. A response that trickles can therefore block the call indefinitely. Heartbeats, a wedged chunked-encoding body or a misbehaving proxy can each cause it.

He can enforce a deadline himself by tracking `time.monotonic()` at the loop level and cancelling an overlong request. The preferred route is the SDK: `client.beta.sessions.events.list()` and `client.beta.sessions.events.stream()` handle timeouts and retries sensibly.